`style-src` and `font-src` are two Content-Security-Policy restrictions on the iframe of an MCP app widget. Per Anthropic's `build-mcp-app` skill in the `mcp-server-dev` plugin, `style-src` keeps external CSS from loading, and the fix is to inline styles in a `<style>` tag. The `font-src` restriction keeps fonts from loading, and the fix is to use system fonts, for example:

```css
font: 14px system-ui
```